**Questions a legal operations team asks before choosing a Claude model for summaries**

*Which model do we try first?*
Claude Opus 5.6, whose API ID is `claude-opus-5-6`. Accuracy is the requirement that drives this choice: a legal summary has to be correct, so Anthropic recommends Opus 5.6 as the starting point.

*When does a smaller model make sense?*
When your documents are long enough or numerous enough that cost becomes a concern. In that case, test a smaller model such as Claude Haiku 5.5.

*How large is the cost gap?*
Anthropic estimated the bill for 1,000 sublease agreements, each 300,000 characters long and counted as 108,000 input tokens.

- On Claude Opus 5.5 the total is about $556 USD. Input at $4.00 per million tokens comes to $432. Output at $20.00 per million tokens comes to $124, assuming 6,200 tokens per summary with thinking included.
- On Claude Haiku 5.5 the total is about $61.75 USD. Input at $0.50 per million tokens comes to $54. Output at $2.50 per million tokens comes to $7.75, assuming 3,100 tokens per summary with thinking included. These are Haiku 5.5's long-prompt prices, which apply because every prompt in the estimate exceeds 100,000 tokens.

*The estimate covers Opus 5.5, yet the recommendation is Opus 5.6. Can we still use it?*
Yes, as a guide. Both models charge $4.00 USD per million input tokens and $20.00 USD per million output tokens. Their token counts can differ, however, so matching prices do not guarantee a matching total.

*Will our invoice match these totals?*
It might not. The length of the output changes from one document to another and even between runs on the same document.